"Why won't it just give me a standard form?" a legal operations manager asks, after her request for a board approval came back with a halt instead of a draft.

The written-consent skill in the corporate-legal plugin of Anthropic's claude-for-legal repository tells Claude to stop when there is neither a configured consents repository nor a seed consent (a prior example) to work from. The skill gives its reason: a board consent drafted without the company's house format "will need more correction than it saves." Resolution language, recital depth, authorisation boilerplate and signature-block conventions all carry house-specific choices, and the skill says a reviewer would rewrite them from scratch if the draft began from a generic template.

The skill describes draft attempts without a precedent as the "highest-rework-to-value output" it can produce, and it states that the hard stop is intentional.